Halfway along a line of his Claude Code prompt, a backend developer decides that everything before the cursor is wrong. Later he wants to cut a function call with its whole argument list. Both edits are short in vim editor mode (enabled through `/config` → Editor mode), working in NORMAL mode.

For the first, `d0` deletes from the cursor back to the beginning of the line. `c0` changes that stretch, and `y0` yanks (copies) it.

For the second, the `%` motion jumps to the matching `()`, `[]` or `{}` bracket, starting from the next bracket on the current line when the cursor isn't on one. `d%`, `c%` and `y%` delete, change or yank from the cursor through the bracket that `%` jumps to. These three bracket commands require Claude Code v2.1.301 or later.